**Sending projects for customers with their own EFS storage**

Sending projects are the Google Cloud projects that carry an end customer's Messages API requests. When the customer holds their own key and bucket in Enterprise Frontier Safeguards (EFS, beta) on Claude Models on Google Cloud (Google managed), the platform asks its Anthropic account team to set them up. The project where the platform saved its own bucket can't be one. Each must have no EFS bucket set and must not be used for EFS by another organization. Breaking these rules may cause failed requests or data that never arrives in the customer's bucket.